A consultancy builds one Model Context Protocol (MCP) client for many customers. Some customers log in through plain OAuth 2.1 servers, and others use servers that also implement OpenID Connect (OIDC). Its lead engineer, Dmitri, goes looking for a second, OIDC-only rulebook on keeping sessions renewable.

MCP SEP-2207 (OIDC-Flavored Refresh Token Guidance, created 2026-02-04, Final) did not create one. It rejected a separate OIDC-specific specification in favor of a unified approach that works for both pure OAuth and OIDC deployments.

Dmitri can follow the same steps for every customer, provided his client stores refresh tokens securely. It SHOULD include `refresh_token` in `grant_types`. It MAY add the `offline_access` scope, which explicitly requests a refresh token, when the Authorization Server's `scopes_supported` contains it. It MUST NOT treat either as a guarantee. For authoritative requirements he should check the current MCP specification and its changelog.